**When extra tokens are worth paying for**

An agent working through a codebase, or a request that demands a long chain of reasoning, is the kind of Claude workload where added token spending buys useful capability. Agentic coding and complex reasoning therefore belong toward the upper levels of the scale. How high depends on the model: for agentic coding on Claude Sonnet 5.5, the guidance is `medium` for well-specified tasks and `high` for harder or longer ones. These values are levels of the Claude API's `effort` parameter.